A compliance reviewer wants to know what written record will reach the file each time a client's allocation is adjusted. Step 5 of the portfolio-rebalance-review skill in Claude for Financial Advisors gives every rebalance a rationale memo for the compliance file, which it treats as a books-and-records item. Claude is told to read `templates/rebalance-rationale-memo.md` in the skill's folder before writing and to keep its section headings and line labels as written. The memo must state four things: the client objective or investment policy statement (IPS) reference, what drifted and why, what is being changed and what each change addresses, and the tax impact considered. Where the household has no tax-advantaged accounts, the memo says so.